For a team that already has its own workflows in an Astravue workspace, one Claude marketplace plugin is described as complementing that workspace and working alongside those workflows. Its tools reach tasks and subtasks, dependencies, custom fields, statuses and tags, along with time tracking, saved filters, and workspace members. That plugin is the Astravue App.